**Using one SSH engine for every host**

Code in Claude Desktop on 3P has two ways to connect over SSH, the device's OpenSSH `ssh` program and a library built into the app. The default behavior normally uses OpenSSH, but a Windows device keeps using the built-in library for any host it has already reached that way, so engines can differ between hosts. An administrator removes that variation by choosing `system-openssh` or `builtin` rather than `auto` or no value. These three values belong to the enum key `sshTransport`, labeled "SSH connection engine" and supported since version 1.52386.0.